A QA engineer is setting up a fresh machine to test Anthropic's commerce-agents repository. She needs to know what to install and why tests appear in more than one place.

`requirements.txt` installs the repository's seven packages and their pinned dependencies, and `scripts/install.sh` runs that install. The direct command is:

```bash
pip install -r requirements.txt
```

The testing and linting tools come from a second file: `requirements-dev.txt` adds pytest and ruff, so she needs it as well.

Tests are split by scope. The root `tests/` folder holds the suites that span packages, covering both roles (the shopping agent and the merchant agent) on all three paths: the Messages API, the Claude Agent SDK and Managed Agents. Each package also keeps its own `tests/` folder.